Users of Lukas's chat interface complained that its menus showed labels like `code_review`. He had started a hand-written table that mapped such identifiers to friendly wording.

The Model Context Protocol (MCP) 2026-07-28 schema already separates the two. In metadata such as `PromptReference`, which identifies a prompt, `name` is intended for programmatic or logical use. The optional `title` is meant for UI and end-user contexts: it is human-readable and understandable even to people unfamiliar with the domain's terminology.

Lukas's client should therefore show `title` when it is there and fall back to `name` when it is not. One exception applies to a `Tool`: when `title` is missing, `annotations.title` takes precedence over `name` if it is present.

```json
{"type": "ref/prompt", "name": "code_review", "title": "Review my code"}
```